`ant auth login` is the interactive sign-in command of the `ant` CLI, the command-line tool for the Claude API. It opens a browser-based OAuth flow against the Claude Console and saves the resulting credentials under `$ANTHROPIC_CONFIG_DIR`, whose default location depends on the operating system. Its `--no-browser` flag covers remote hosts and other environments that have no local browser: the CLI prints the authorize URL, and you paste the returned code into the terminal.

```bash
ant auth login

# On a remote host without a browser:
ant auth login --no-browser
```